**Q: I'm onboarding a team that has never used Claude Code, and we have no training budget this quarter. Is there any official course I can send them?**

Yes. Claude Academy, at academy.claude.com, offers two free, self-paced courses that administrators can share: Claude Code 101 and Claude Code in Action. Their addresses are https://academy.claude.com/courses/claude-code-101 and https://academy.claude.com/courses/claude-code-in-action. Because they are self-paced, developers can take them on their own schedule. Two other resources help newcomers too. The Claude Code Quickstart is a first-session walkthrough from install to working with a project, and Common workflows covers patterns for everyday tasks such as code review, refactoring, and debugging.